Leftover store directories and missing note updates follow each hard kill of a genealogy site's family-tree agent. The operator ends the Python process abruptly, even when a job is halfway done.

A webhook-triggered self-hosted worker for Claude Managed Agents (beta) exits cleanly by canceling its tasks first and then waiting for them. Anthropic's Python sample keeps running tasks in a set and does this:

```python
inflight: set[asyncio.Task[None]] = set()

async def shutdown() -> None:
    for task in inflight:
        task.cancel()
    await asyncio.gather(*inflight, return_exceptions=True)
```

Cancellation plus the `asyncio.gather(*inflight, return_exceptions=True)` wait gives an in-flight work item the chance to upload memory files it changed and to remove its store directories before the process exits. The function must be awaited from the host's shutdown hook, such as an ASGI lifespan shutdown.